A roofer emailed a homeowner, who answered with a text message. The roofer's next email is still queued for tomorrow, and another prospect has just returned an automatic vacation notice.

Three universal rules in the outreach-composer skill of Anthropic's Small Business plugin apply.

The first is to stop the sequence on any reply. The queued email should not go out, because a follow-up landing after someone already answered is, in the skill's words, "the clearest possible sign of automation." An out-of-office message counts as a reply until it expires, so the vacationing prospect's sequence stops for that period too.

The second is to match the prospect's medium. Since the homeowner replied by text, the follow-up is a text.

The third is never to send two messages in the same 48 hours.